Under 160 characters is the length given for the meta description that Claude recommends for web-facing marketing content, such as a blog post or landing page, in Anthropic's marketing plugin. That description is one of four places recommended for a topic-based primary keyword, alongside the headline, first paragraph and subheadings. Claude is further told to point out where internal and external links could go and where images could carry alt text. These SEO considerations are part of the draft-content skill in the GitHub repository anthropics/knowledge-work-plugins.